"What do I even type?" Dana chairs a neighborhood association and has a CSV of resident survey answers to present to its planning committee. She wants the strongest relationships, laid out clearly.

In the Claude app (web or desktop at claude.ai), she uploads the CSV and sends this prompt:

```
Show me what this data is telling me. I'm looking for the strongest relationships in here. Can you give me a correlation matrix and let me click into any pair to see the scatter? Flag anything that surprises you. Don't hold back on making this readable; I'm presenting this to a committee.
```

A correlation matrix is a grid showing how each pair of variables relates, and Claude makes its cells clickable so that each opens a scatter plot. The "surprises" line asks for Claude's interpretation, which Dana should check. Mentioning the committee shapes how much the labels assume.